**Using a URL as an MCP client's ID**

An MCP (Model Context Protocol) client connecting to a protected HTTP server can present a URL as its client ID instead of a pre-registered one. The authorization server must be able to fetch that URL from its own network, and if it keeps a list of trusted client domains, the list must include the URL's host. The MCP Inspector takes such a URL through `--client-metadata-url`. This mechanism comes from the OAuth Client ID Metadata Document specification (`draft-ietf-oauth-client-id-metadata-document-00`).